A clinic client may not know that an "answer" is a court document, so a letter using the word should say what it means on first use. One model sentence does this: "We filed your 'answer' — that's the document that tells the court your side of the story." That example, and the rule that an unfamiliar legal term gets explained the first time, are directions given to Claude by the client-letter skill in the legal-clinic plugin of Anthropic's claude-for-legal repository.